New law clinic students need to know which work is reviewed before it goes out and how that review happens. The answer depends on the supervision style stored in the clinic's CLAUDE.md, the file holding the clinic profile for the legal-clinic plugin in Anthropic's claude-for-legal repository. A reminder built from that setting closes the list of verification habits in the plugin's `/ramp` onboarding skill.